**ai-readiness (Postman plugin)**

`ai-readiness` is one of the components included in the Postman plugin for Claude. Its listing says to use it when assessing or improving how well AI agents can work with an API, in three respects: discovering the API, calling it, and recovering from errors with it. The component produces a score, and the thing it scores is an existing Postman collection or an existing OpenAPI spec.